**I want Claude to pick the right patient from a list. OK to put the patient names in an `enum` on a strict tool?**

No. When you use structured outputs or tools with `strict: true` on the Claude API, JSON schema definitions must not contain protected health information (PHI). The rule covers `enum` values, and it equally covers property names, `const` values, and `pattern` regular expressions. These schemas are compiled into grammars and cached separately, without the PHI protections that prompts and responses get.

Put the patient list in the message content instead. That is the only place patient-specific information should appear, and HIPAA safeguards protect it there.